A recipe app tags dishes by cuisine using an integration built on Claude Haiku 4.5. A newer Haiku has come out, but the one developer is busy until spring and wants to know whether the current setup can stay. She also copied a setting from a newer example that controls how hard the model works, and wonders whether it applies.

Claude Haiku 4.5 is the previous-generation Haiku and is still served, so the integration can keep running. Its limits are a 200K context window and 64K max output.

The copied setting does not apply: Claude Haiku 4.5 has no `effort` parameter. Reasoning on this model uses manual extended thinking, where the developer sets a thinking budget with `budget_tokens`. When she later moves to Claude Haiku 5.5, `budget_tokens` must come out, because that model returns a 400 for it.